**One deletion and one comparison per values file**

Every environment's sandbox values need a quick review before the chart upgrade that puts self-hosted Claude Managed Agents sandboxes on the Agent Sandbox `v1beta1` API. The deletion concerns `gke.sandboxAPIVersion`: take it out wherever it was set, and skip this if it never was. The comparison concerns images: any `image.tag` or `image.references` has to agree with the server's release. Both happen in `cma-values.yaml` and make up step 2 of the move on GKE.